**Q: I keep seeing announcements about "client-side checks" ending and "server-side checks" staying. What do those terms mean for Claude Desktop on 3P, and when is the cutoff?**

Both terms refer to the safety review of Claude's actions in Auto mode. "Client-side checks" means the built-in safety check in Claude Code, the software that runs Claude Desktop's sessions. That check reviews actions when your model provider doesn't. "Server-side checks" means the review done by the provider, such as Google Cloud's Agent Platform.

The built-in safety check ends on February 16, 2027, at 10 AM Pacific Time (18:00 UTC). The date applies to all organizations.